**What the built-in guard stops a user's mod from rewriting**

Claude Code's built-in guard, `sec-default@builtin`, is a policy mod that loads ahead of the mods users install. A mod is a plugin that runs code inside Claude Code. When the guard loads, a user's mod is blocked from rewriting four things:

- the system prompt
- the managed `CLAUDE.md` and other managed instructions
- the answer a mod gets when it reads settings
- the tool list and tool descriptions of a managed MCP server that has connected